**Q: Our EFS bucket lives outside the US. Where in CloudTrail do Anthropic's role assumptions show up, and is object activity part of that check?**

Open **Event history** in AWS CloudTrail in `us-east-2`. For Enterprise Frontier Safeguards (EFS, in beta) on Claude Platform on AWS, that is the region to check whichever region holds your S3 bucket. Look at the `AssumeRole` calls into the IAM roles that your setup created. Each should come from the Anthropic AWS account that your setup file named, and another caller is a reason to contact your Anthropic account team.

Object activity is handled separately. To log reads, writes and deletes of objects too, follow the "Anthropic's calls in AWS CloudTrail" guidance.